`type` and `skill_id` are the two required fields of every entry in `container.skills`, the array that lists Agent Skills in a Claude Messages API request. An Agent Skill is a folder of instructions, scripts, and resources that extends Claude. A third field, `version`, is optional: an entry may go without it, or may include it to pin the request to a specific version of the Skill. The smallest valid entry therefore has two keys, as in this Python SDK example:

```python
{"type": "anthropic", "skill_id": "docx"}
```